**People keep mentioning an "executor" when they talk about Claude's browser use tool. Is that a service I sign up for?**

No, it is part of your own application. With the browser use tool (`browser_toolset_20260801`) on Claude Platform, the executor is the code that drives the browser and produces the tool results.

When a response contains calls to the toolset's individual actions, called member tools, such as `navigate` followed by `read_page`, your executor performs them against your browser automation. Your application then returns the results in its next request. This holds for every member tool call: none of them run on Anthropic's side, so a working setup needs a browser and automation that you operate.